**Scope management in financial analysis with Claude**

Scope management means limiting how many companies Claude analyzes in a single request. The technique is to break a large financial analysis into smaller groups of 5-10 companies and then combine the results from those groups. It addresses a specific problem: a request that covers 50 or more companies at once can produce overwhelming results, or it can cause the analysis to fail entirely.